The longest range drops from 31 days to 3 when a Claude Platform usage or cost report grouped by project or project tag gains one or more other dimensions. Up to 5 project tags are still allowed in `group_by[]`. Finer buckets are no longer available: `time_bucket_width` must be `1d` or left unset, since `1h` and `1m` are unsupported. An "other dimension" in the Usage and Cost Analytics API is one like `model`, meaning anything except `claude_project_id`, project tags, `cost_type` and `token_type`. This reporting is in beta (`analytics-usage-cost-2026-08-24`).